# Study notes: remembering Claude API status class names

The Anthropic Java, PHP and Ruby SDKs build their status classes from a shared set of stems. Learn the stem, add the language's suffix, and remember one irregular case.

**Suffix and location**

- Java adds `Exception`, in the `com.anthropic.errors` package.
- PHP adds `Exception`, in the `Anthropic\Core\Exceptions` namespace.
- Ruby adds `Error`, in the `Anthropic::Errors` module.

| Status | Java and PHP | Ruby |
| --- | --- | --- |
| 400 | `BadRequestException` | `BadRequestError` |
| 403 | `PermissionDeniedException` | `PermissionDeniedError` |
| 404 | `NotFoundException` | `NotFoundError` |
| 409 | `ConflictException` | `ConflictError` |
| 413 | `ContentTooLargeException` | `ContentTooLargeError` |
| 422 | `UnprocessableEntityException` | `UnprocessableEntityError` |
| 429 | `RateLimitException` | `RateLimitError` |
| 504 | `GatewayTimeoutException` | `GatewayTimeoutError` |
| 529 | `OverloadedException` | `OverloadedError` |
| Any 5xx | `InternalServerException` | `InternalServerError` |

**The irregular case is 401.** Java names it `UnauthorizedException`. PHP has `AuthenticationException`, and Ruby has `AuthenticationError`.

**The last row is a range.** Despite its name, the internal-server class covers every 5xx response, such as 500, 504 and 529. It overlaps the two rows above it, and a handler for 504 or 529 is reached only when it is written first:

```ruby
begin
  draft_reply # your own method
rescue Anthropic::Errors::OverloadedError
  :status_529
rescue Anthropic::Errors::InternalServerError
  :other_5xx
end
```

The Rust SDK expresses the same range as a match arm, `CallError::Api(error) if error.is_server_error()`.

**Self-check**

1. Which Java class handles a revoked API key's 401? `UnauthorizedException`.
2. Which Ruby class handles a request over the size limit? `ContentTooLargeError`, for 413.
3. Which PHP class catches both a 500 and a 504? `InternalServerException`.